**Finding the person behind an attestation**

*Hey! Does Security posture in the Compliance API say who signed off on a control? I expected a name or an email somewhere.*

It identifies the person by user ID, in the `attested_by` object inside a control's `attestation`. In the example response for a key holding `read:compliance_org_data` and `read:compliance_user_data`, every non-null attestation has one:

```json
"attestation": {
  "state": "in_force",
  "attested_at": "2026-10-20T15:04:00.220114Z",
  "comment": null,
  "attested_by": {
    "type": "user_actor",
    "user_id": "user_01WxYzAbCdEfGhJkMnPqRsTu"
  }
}
```

Next to it sit `state`, `attested_at`, and `comment`. Expect `attested_by` to be `null` when the key holds neither `read:compliance_user_data` nor `read:org_audit`, when the person's account is deleted or being deleted, or when the endpoint doesn't return who attested for that organization.